**Claude Tag bundle rules and redacted values**

A Claude Tag bundle rule can block requests by comparing a value in them. When sessions run through a self-hosted Agent Proxy, such a rule stops matching if the value it compares is redacted. Redaction is the proxy feature that keeps header values, and on a best-effort basis query values, out of the checks (request descriptions) sent to Anthropic. Before redacting a header or query value, look at whether any blocking rule in a bundle depends on it.